The default bounds of a workflow run under dynamic workflows (beta) are wide on a self-hosted Claude Managed Agents server: one run can start 1,000 agents and can last about a day. A workflow run is the background execution of a script written by an agent. To limit its cost, have clients set a session budget on every session whose agent has workflows. Budget amounts are given in cents, so "500" means $5.